**Q: My HTTP layer builds beta headers per request, from whatever is new in that request. Will that bite me with server tools defined mid-conversation?**

It will, if the server tool requires a beta header of its own. On the Claude Messages API, `inline-tools-2026-09-15` enables defining a tool by value, as a `tool_definition` in a system message's `tool_addition` block. It doesn't stand in for the tool's own header, because dated tool types keep their beta headers.

The requirement also outlasts the request that introduces the tool: the tool's header must be sent on every later request in that conversation. Build the header list from the conversation's history instead of from the latest turn, so that once such a tool has been defined, its header stays in the list (`betas` in the Python SDK). By-value definitions are in beta on models that support mid-conversation system messages, including `claude-opus-5-6`.